**Design note: observing dropped thinking in a multi-account service**

Our service calls the Claude API from more than one account and lets a router choose the model. Preserved thinking, the feature that decides which returned thinking blocks a Claude model can use, may drop blocks without failing a request, so we need visibility into drops.

**Signal.** We log the response's `input_transformations` field, which lists thinking blocks the API dropped or let through.

**Causes to consider when a drop appears.**

*Account binding.* Thinking from Claude Sonnet 5.5, Sonnet 5.6, Haiku 5.5, Opus 5.6, Fable 5.2 and Mythos 5.2 is usable only in the producing account or a linked one. Elsewhere it is dropped and unbilled, and the request doesn't fail because of it. What counts as the account varies by platform.

*Account standing.* The API can also drop blocks whose account of origin isn't in good standing.

*Model changes we didn't make.* The router, a fallback after a refusal, or a server-side fallback can put a different model on a turn, and so can another provider. We keep sending the entire conversation. Turns holding a `fallback` block follow their own rule about which blocks to omit.

*Prefix mismatches.* The prefix check fails a block when `system`, `tools` or an earlier message has changed. `prefix_mismatch_behavior` decides whether such a request gets a 400 error or has the failing blocks dropped. Because dropping thinking has a cost, we treat drops from this cause as bugs in our request builder and fix the code that edited the history.